**Q: Cash flow questions with FreshBooks and Claude: what can I ask?**

According to its Claude marketplace listing, the FreshBooks connector gives a real-time read on money coming in and going out of your business. The listing names three kinds of request under the heading "Track Revenue and Cash Position." You can ask Claude to compare periods, to flag slow months, or to summarize your overall cash position. In practice that could be a question such as "Which months were slow?" or "Summarize my cash position." Answers come directly from your FreshBooks account, and the connector does not make changes on your behalf.